An observatory's Rust scheduling assistant starts long telescope exposures with async tools on the Claude Messages API: each call gets a `tool_result` with `status: "running"` at once and a final `tool_result` later. Clouds sometimes ruin an exposure. The developer's plan is to build the failure reply with the SDK helper `error_result()` and then attach a `status` to it.

That block would be invalid. One `tool_result` block can't carry both `status` and `is_error`, and the Rust SDK's `error_result()` sets `is_error`. The rule is the same in every SDK: if a helper fills in `is_error` for you, leave the helper out and build the `tool_result` block yourself.

The hand-built failure block has `status` only, with the ID of the original call in `tool_use_id`:

```json
{
  "type": "tool_result",
  "tool_use_id": "<id of the exposure call>",
  "content": "Exposure of M31 aborted: cloud cover.",
  "status": "failed"
}
```